**One project serves two cost centers. Can I split its Claude spend 50/50 and cap each share? I'd also like to rename a tag.**

None of the three is supported. Project tags on Claude Enterprise don't include splitting spend across tags, spend limits by tag, or renaming tags or values. A project can carry up to 16 separate tags, such as `cost_center` and `client_matter`, so you can report on it along several categories. Each tag holds exactly one value per project, though, which means the project's spend can't be divided between two values of `cost_center`. Because renaming isn't available, settle on tag names and values before creating them.